A computer science student is building a video study-group app in React Native for his final project. He is unsure about ordering: should he subscribe to events before entering the call or after, and what comes last?

The Zoom plugin's `zoom-video-sdk-react-native` skill, in the anthropics/knowledge-work-plugins repository, gives the lifecycle of a Zoom Video SDK React Native app as six stages:

```text
init -> listeners -> join -> helpers -> leave -> cleanup
```

Initialization comes first. Event listeners come second, so they are in place before the app joins the session. Helpers, the wrapper's APIs for features such as audio, video and chat, follow the join. The app then leaves the session, and cleanup is a separate final stage after leaving.

That settles his question: listeners precede join, and cleanup ends the sequence. The skill's Lifecycle Workflow page is at `concepts/lifecycle-workflow.md`.